A power cut took down the office machine that runs a veterinary clinic's appointment agent. When it came back, the agent's sessions from that morning were gone. The developer had started the self-hosted Claude Managed Agents server with a short settings file that said nothing about storage.

The setting responsible is `store.backend` (environment variable `CMA_STORE__BACKEND`), which decides where the server keeps its data. Left alone, it is `memory`, and any restart wipes that store. The other value, `postgres`, is the one for data that has to outlast a restart:

```yaml
store:
  backend: postgres
```

This switch also calls for a PostgreSQL connection string in `store.database_url`, a `server.api_key` unless `auth.refuse_server_api_key` is `true`, and an encryption key in `CMA_STORE__CREDENTIALS_ENCRYPTION_KEY` unless `store.allow_unencrypted_credentials` is `true`. Some deployments need that key either way.